A junior associate at a management consulting firm hears a partner mention a vendor that turns staffing records into guidance for clients. She wants to know what the company does before the next team meeting.

The vendor is Aura Intelligence, a small software company in North America. Aura runs an AI-driven platform for what it calls Organizational Decision Intelligence, or ODI. According to Anthropic's case study on the company, Aura uses Claude in Amazon Bedrock to transform billions of workforce data points into a foundation for decision-making. The platform serves three kinds of clients: management consulting firms like hers, private equity firms and hedge funds. What these clients receive from Aura are insights meant to support critical business decisions.